**How to bring PostgreSQL back after a full disk (self-hosted Claude Managed Agents, Docker Compose)**

You arrive here after write requests returned `529`, a check such as `df -h` on Linux showed Docker's disk full, and possibly reads began failing because PostgreSQL, which shares that disk with session volumes, stopped. A `529` with free disk space calls only for a retry, as the server might be under load.

**1. Rescue files, then free space.** With the session's container stopped, copy anything you want from the volume you're about to delete. Going through a container won't work on a full disk, so on Linux write directly to another one:

```bash
(umask 077 && sudo tar \
  -C "$(docker volume inspect -f '{{.Mountpoint}}' <volume-name>)" \
  -cf - . > <file-on-another-disk>)
```

Delete the volume with `docker volume rm <volume-name>`. Its files can't be restored.

**2. Clean the terminal.** Compose would pass these variables to your server, which would use them for model calls:

```bash
unset ANTHROPIC_BASE_URL ANTHROPIC_API_KEY ANTHROPIC_AUTH_TOKEN
```

**3. Describe your stack.** When you use extra Compose files, `COMPOSE_FILE` must list all of them, along with `docker-compose.yml` and any `docker-compose.override.yml`:

```bash
export COMPOSE_FILE=docker-compose.yml:docker-compose.egress.yml
```

A custom project name goes in `COMPOSE_PROJECT_NAME`.

**4. Restart from the Compose directory.**

```bash
docker compose restart postgres
docker compose up -d
```

**5. Prevent a repeat.** An agent command that filled the disk can run again, so interrupt its session immediately and then free more disk space.